The harbor office at a marina runs two bots that click through a berth reservation program. One was written long ago and one more recently. After the developer pointed both at Claude Opus 5.6, neither moved the mouse, and both logged a 400 error.

The cause is the version of the computer use tool, which lets Claude operate a screen. One bot declares `computer_20250124` and the other `computer_20251124`. Claude Opus 5.6 rejects both, along with any other version earlier than `computer_toolset_20260801`. On the Claude API, the error message names the rejected type and begins with this text:

```text
'claude-opus-5-6' does not support tool types:
```

Upgrading the older bot to `computer_20251124` wouldn't help. Each bot should send the `computer_toolset_20260801` entry with no `name` or display dimensions, drop the earlier version's beta header, and have its agent loop updated for the toolset.